Anyone checking what the Model Context Protocol (MCP) requires today about statelessness should rely on the current MCP specification together with its changelog, because those are the authoritative requirements. The proposal that recorded the accepted stateless design is not updated when the protocol changes after finalization. That preserved record is SEP-2575, "Make MCP Stateless", a Standards Track proposal dated 2025-06-18 with Final status, and it shows the design only as accepted.